Stock counts at a bicycle shop live in an old desktop program, while supplier prices live on websites. An agent built on the Claude API operates both and also calls a custom `save_count` function. After the developer switches on schema enforcement for every entry in the tools list, the request is rejected.

The cause is an exception in strict tool use, the feature that `strict: true` enables so that tool inputs follow a JSON Schema. Two toolset entries don't accept the flag: `computer_toolset_20260801` for computer use and `browser_toolset_20260801` for browser use. Setting it on either one is enough for the request to be rejected.

The remedy is to remove `strict: true` from those two entries. The `save_count` tool can keep `"strict": true` beside its `name`, `description` and `input_schema`.